A tutoring app keeps hour-long study sessions with students. Now and then the first Claude model refuses a turn, and the developer's code resends the whole session to a second model. Those resends show up as spikes on the bill, and the student watches an answer restart from its first word.

Fallback credit, a beta feature of the Claude API, addresses both symptoms. The refused response hands back a token. When the retry on the other model carries that token, it is billed as though the conversation had lived on that model from the beginning. The same token can also allow the second model to complete a partial answer.

To use it on the Messages API, send the `fallback-credit-2026-07-01` beta on both calls, read `stop_details.fallback_credit_token` from the refusal, and pass it as `fallback_credit_token` on the retry.